**Hey, quick one from a newcomer. My dashboard shows how big each chat is in tokens, and a nightly job reprocesses chats in bulk. Do both work with the new thread feature?**

Neither works with it. Message threads (a Claude Messages API beta: the `thread` request field plus the header `message-threads-2026-08-12`) support neither token counting nor Message Batches, so the nightly batch requests have to go without `thread`.

For the dashboard, take your own copy of the conversation and run token counting on all of it, together with the `system` prompt and `tools` from the create request. Continue requests leave those two out and carry only new messages, so counting one of them understates the total.